**Recording why a tunnel token was rotated**

When rotating an MCP tunnel's token through the Claude Admin API, a caller can attach a free-text explanation that is kept for audit and operational context. The text has a maximum length of 1024, and the caller may also send null or leave it out. It travels in the request body as `reason` on `POST /v1/organizations/tunnels/{tunnel_id}/rotate_token`. This beta endpoint is deprecated, and `/v1/tunnels` on the Claude API replaces it ahead of its removal after a migration window.